Customers of a car-rental company complain that the Ruby chat assistant is sometimes slow. The on-call engineer wants to see how much of each page load is spent talking to Claude, and is about to sprinkle start and stop timestamps through the code.

The Anthropic Ruby SDK already has OpenTelemetry tracing for this. It emits a span, which is a trace record of one operation, for each request that it sends to the Claude API. One condition applies: the application has to register an OpenTelemetry tracer provider. With a provider registered, the SDK produces the spans itself, so calls such as `anthropic.messages.create` need no hand-written timing code around them.

The engineer's work is to register the tracer provider in the application and then send the spans to the observability platform that the company uses, where each request from the SDK can be examined.